**We're joining records from `GET /v1/compliance/activities` into a per-meeting timeline. What keys does a notes-distribution record give us?**

A `meeting_notes_distributed` activity, which records the distribution of the Claude Meetings assistant's notes after a meeting, carries two tagged IDs you can join on.

The first is `meeting_assistant_id`, which identifies the run of the meeting assistant whose notes these are and looks like "mtas_01HX...". The `meeting_assistant_started`, `meeting_assistant_updated` and `meeting_assistant_stopped` activities have a field of that name too.

The second is `claude_project_id`, which identifies the Claude project the meeting's notes are written to and looks like "claude_proj_01HX...". It is the same project that the meeting's other records name. On `meeting_notes_distributed`, both fields are strings that are not marked optional.